The second request of a Claude Messages API tool loop repeats the whole first request: `model`, `max_tokens`, `tools` and the original user message. It then adds two entries to `messages`, an `assistant` message with the first response's `content` and a `user` message with the tool's result.

```json
"messages": [
  { "role": "user", "content": "What should I pack for Lands End today?" },
  {
    "role": "assistant",
    "content": [
      { "type": "thinking", "thinking": "", "signature": "EosnCkYICxIMMb3L" },
      {
        "type": "tool_use",
        "id": "toolu_01T1x1fJ34qAmk2tNTrN7Up6",
        "name": "get_weather",
        "input": { "city": "San Francisco" }
      }
    ]
  },
  {
    "role": "user",
    "content": [
      {
        "type": "tool_result",
        "tool_use_id": "toolu_01T1x1fJ34qAmk2tNTrN7Up6",
        "content": "Morning fog, then sun. High of 64°F, wind 15 mph."
      }
    ]
  }
]
```